Narrowing a Files API listing to a single Claude Managed Agents (beta) session involves a header that is easy to forget, because `client.beta.files` leaves it out. SDK code must pass `betas: ["managed-agents-2026-04-01"]` itself, while a hand-built HTTP request carries the header line shown below. The parameter that depends on this header is `scope_id`, which takes the session ID and appears in REST as the query string `?scope_id=<session_id>`.

```
anthropic-beta: managed-agents-2026-04-01
```